Say a certificate authority (CA) replacement stopped halfway on a Claude Enterprise MCP tunnel, and the proxy on an added host might still serve the old server certificate. Printing fingerprints may not reveal that old CA, so take its fingerprint from your records and put it on the expected list. A failed replacement or a lost CA is handled the same way. The tunnel check calls this step **Add any other CA that a proxy might still serve**.